**What a continuing responsibility needs**

For Claude to carry a responsibility over time, it first needs a home for the work: a new or existing channel that both Claude and the person post in. Next it needs access to the material it must read. Then comes a statement of the goal, its ownership and the decisions to bring back, followed by corrections along the way. Those four steps make up the handover of an ongoing job in Claude Tag.